An on-call engineer at an online bookstore is writing the runbook for halting the catalog-sync agent. The open question is whose credentials the person on duty needs at three in the morning.

Pausing an agent on a self-hosted Claude Managed Agents server takes the single sign-on token of either an administrator or the person who created that agent. The server API key can stand in for the token in two situations: the server has no single sign-on, or a token can't be obtained.

The runbook shouldn't assume that the key always works, because the server's single sign-on settings can refuse it. Before an incident, the engineer checks those settings and notes who the administrators are and who created the catalog-sync agent, so the responder knows which credential to use.